**Q: I'm reading a coordinator agent back with the Anthropic Terraform provider. What do the items in its list of spawnable agents look like?**

In the `anthropic_beta_agent` data source, which retrieves a Claude Managed Agents agent, that list is `multiagent.coordinator.agents`. It holds the agents the coordinator may spawn as session threads, each resolved to a specific version. An entry takes one of two forms, `advisor` or `agent`.

The `advisor` form carries a single read-only string, `model`, which is the advisor model id. The `agent` form carries two read-only values: `id` (String) and `version` (Number). An advisor is therefore described by its model, and an agent by its identifier and version. The parent `multiagent` attribute is null when the agent is single-threaded. The provider is in public beta, so breaking changes are possible.